**Can a Claude Console organization upload plugin versions by API?**

*I run our organization in Claude Console and assumed plugin management came along with API access.*

No. The Claude Plugins API is offered to Claude Enterprise organizations only, and that covers Create Plugin Version (`POST /v1/organizations/plugins/{plugin_id}/versions`), the endpoint for uploading a new version of an organization-owned Plugin. Claude Platform organizations, meaning those in Claude Console, can't use it. A second exclusion applies as well: organizations with HIPAA readiness enabled don't have the Plugins API. Eligibility therefore takes both conditions together, a Claude Enterprise organization and HIPAA readiness not enabled.